# Worked example: from one launch to a weekday routine in Claude Cowork

A marketer preparing a spring campaign creates the folder `Content / Spring-Launch` on her machine and drags in three files:

```
campaign-brief.docx
brand-guidelines-2026.pdf
top-performing-examples.docx
```

She points Claude Cowork at the folder and asks for a blog post, landing page copy, emails and ad copy. Claude writes each asset against the brief, guidelines and examples, and saves each one in the same folder as a separate file.

To improve the result, she adds an example she likes to the folder so that Claude will match its structure and voice. She also appends "draft three versions with different angles" to her request and picks the strongest version.

More campaigns are coming, so she creates a project from the parent `Content` folder. The brand guide and voice rules now stay attached from one campaign to the next.

Her team has the Marketing plugin, whose `/draft-content` skill is a starting point that she can adapt to her own practices. She captures what the session taught with this message:

```
Make what we've done in this task so far into a skill, or edit the /draft-content skill with my feedback.
```

Last, she automates the routine. Scheduled in the sidebar is one way to set it up, and asking Claude is the other:

```
Set up a scheduled task for every weekday at 9am: check Content for new briefs and run /draft-content on each, writing the full content set to a campaign subfolder.
```

Each weekday at 9am, the customized skill drafts the blog, landing page, emails and ad copy for any new brief.